Curious to see what happens, a developer at an event-planning agency proposes plugging the company's Azure key into claude.ai over lunch while everyone else keeps working. On Claude Enterprise, that experiment would reach all of her colleagues. Adding a customer-managed encryption key (CMEK) turns off or changes some features for every user, because the key covers the entire organization. It also can't be removed or replaced afterward.

The way to try CMEK first is to use a separate organization. She adds an Azure Key Vault key there and looks at how things behave without touching the account that the planners use. Before the real rollout, the agency should know which features turn off or change, and once the key is added it should tell its users what changed.